So that a request served by another process can load the ids a session has already read, the reference agents in anthropics/commerce-agents save provenance when a request or turn ends. `SessionStore` in `examples/demo_common/sessions.py` keeps it beside the transcript in a versioned state document. The record is bounded: `remember` in `commerce_common/types.py` leaves only the newest `PROVENANCE_CAP` entries in each map, so a dropped id has to be read again. The session state classes that carry these maps are `ShoppingSessionState` and `MerchantSessionState`.